Over 300,000 lines of code a month at a 98% acceptance rate is the combined output Anthropic reported for one engineering team using Claude Code on Google Cloud. The figures were published on October 27, 2026, in an Anthropic article on managing costs and demonstrating ROI. They describe Fifth Dimension, where, by Anthropic's account, use of Claude Code among engineers was universal.